**Decision Guide: Which Event to Send to a Claude Managed Agents Session**

A client of Claude Managed Agents controls a session by sending typed events, and the type depends on what the client needs to happen. The cases below map a need to an event.

**The user has something to say, or the agent must be stopped.** Send `user.message` to pass along the user's words. If the agent is in the middle of running and you need to break in, send `user.interrupt`.

**A tool call is waiting for permission.** Reply with `user.tool_confirmation`, which carries an approval or a denial. A call pauses this way under the `always_ask` setting, and also under `auto` when the server did not reach a determination.

**A custom tool call needs its answer.** Return the output with `user.custom_tool_result`. The difference from a confirmation is what you provide: a confirmation allows or refuses a call, while this event supplies a result.

**The work should be graded against a rubric and iterated on.** Send `user.define_outcome`, which begins a rubric-graded iterate loop in the session.

**The agent's behavior should change from now on.** Choose `system.message` when you want a different persona, revised constraints, or context fetched at runtime. It appends privileged system-level context whose effect covers the accompanying turn and all later turns. This event works only when the agent's primary model supports it; Claude Haiku 5.5 does, for example, and Claude Sonnet 5 does not.